**Why an archived federation issuer is missing from the list**

When an issuer that was archived does not show up in the Claude API's listing of an organization's federation issuers, the cause is the default filter: archived issuers are excluded unless you ask for them. To see them, send the List Federation Issuers request (`GET /v1/organizations/federation_issuers`) with the query parameter `include_archived` set to `true`. Omitting the parameter is the same as setting it to false.